# Side by side: creating a memory on the Claude API and on Claude Platform on AWS

The beta Create a Memory operation adds a text document, called a memory, to an existing memory store. Both platforms use `POST /v1/memory_stores/{memory_store_id}/memories`, where the path parameter is the store's `memstore_...` ID. The JSON body, the `anthropic-version` header and the beta header `anthropic-beta: agent-memory-2026-07-22` are also shared. The host and the authentication differ.

On the Claude API, the request goes to `api.anthropic.com` with the API key as a bearer token:

```bash
curl https://api.anthropic.com/v1/memory_stores/$MEMORY_STORE_ID/memories \
    -H 'Content-Type: application/json' \
    -H 'anthropic-version: 2026-10-21' \
    -H 'anthropic-beta: agent-memory-2026-07-22' \
    -H "Authorization: Bearer $ANTHROPIC_API_KEY" \
    -d '{"content": "content", "path": "/P"}'
```

On Claude Platform on AWS, the host includes the region and curl signs the request with SigV4:

```bash
curl https://aws-external-anthropic.$AWS_REGION.api.aws/v1/memory_stores/$MEMORY_STORE_ID/memories \
    -H 'Content-Type: application/json' \
    -H 'anthropic-version: 2026-10-21' \
    -H 'anthropic-beta: agent-memory-2026-07-22' \
    --aws-sigv4 "aws:amz:$AWS_REGION:aws-external-anthropic" \
    --user "$AWS_ACCESS_KEY_ID:$AWS_SECRET_ACCESS_KEY" \
    -H "x-amz-security-token: $AWS_SESSION_TOKEN" \
    -H "anthropic-workspace-id: $ANTHROPIC_AWS_WORKSPACE_ID" \
    -d '{"content": "content", "path": "/P"}'
```

Moving a script from the first form to the second involves four edits:

1. Replace the host with `aws-external-anthropic.$AWS_REGION.api.aws`.
2. Remove the `Authorization: Bearer` header.
3. Add `--aws-sigv4` with `aws:amz:$AWS_REGION:aws-external-anthropic`, and add `--user` with the AWS access key ID and secret access key joined by a colon.
4. Add the `x-amz-security-token` header with the session token and the `anthropic-workspace-id` header with the workspace ID.